**Comparison: a fair clause that is present and a protection that is absent**

Two examples in the contract-review gotchas file of Anthropic's Small Business plugin point in opposite directions. One concerns a clause that appears in the contract and deserves no comment. The other concerns a clause that never appears and deserves a red flag.

| | Mutual NDA confidentiality clause | Liability cap |
|---|---|---|
| Status in the contract | Present, standard, 2-year duration | Absent |
| The file's assessment | Market-norm | Exposure is uncapped under default law |
| Bad response | Red flag for imposing obligations on both parties | No mention at all |
| Good response | Skip it | Red flag with suggested wording |

A mutual NDA is a nondisclosure agreement that places obligations on both parties. Calling a standard 2-year version a red flag destroys the signal-to-noise ratio of the review, so the skill has Claude pass over it.

Silence is the wrong answer for the missing cap. The file holds that, for small and medium businesses, lacking a standard protection is often more dangerous than accepting an unfavorable clause. It names three such protections: a liability cap, a change order process and a consequential damages waiver. Where the contract says nothing, the default legal position applies, usually to the counterparty's benefit.

For the cap, the file gives standard practice as limiting liability to fees paid in the prior 12 months, and it proposes this sentence: "Each party's total liability shall not exceed the fees paid or payable in the 12 months preceding the claim."